**Q: I'm new to Anthropic's Claude for Financial Advisors plugin. Our custodian only has accounts in it, with nothing grouped as a household. How is Claude supposed to work out which accounts to pull?**

The rule file `account-only-systems.md` makes this a step that comes before the read, meaning the pull of data from the system. Claude is told to find the household's accounts itself by searching the system's client and account-owner records for the household members' names. It then asks you, the advisor, which of those accounts belong to the household. The read goes out only after that. These instructions apply to account-only systems, whose records are accounts and their owners and which have no household object to look up. A custodian is one such system.